Priya has just joined a logistics company as a backend developer. On her first day she is told that staff reach Claude through a gateway the company runs itself, and she assumes that means she will have to work in a terminal rather than her editor.

She can stay in VS Code. When an organization runs a Claude apps gateway, the Claude Code extension for VS Code lets people sign in to that gateway straight from the chat panel, the panel beside the files where they talk with Claude.

Two conditions apply. First, the gateway URL has to be set on her computer; until it is, signing in from the chat panel isn't possible. Second, she needs Claude Code v2.1.316 or later. If Priya can't sign in from the panel, those two things are what she should check.